**Pre-launch checklist: a feature that uses bounding boxes from Claude**

Work through these items before shipping anything on the Claude API that depends on where an element appears in an image. A bounding box here is the rectangle `[x1, y1, x2, y2]` given by its top-left and bottom-right corners.

**Prompt**

- [ ] The prompt explicitly requests absolute pixel coordinates, the format Claude handles best. A model sentence is: "Return the bounding box of each table as `[x1, y1, x2, y2]` (top-left and bottom-right corners) in pixel coordinates."
- [ ] Nothing in the prompt asks for normalized values such as a range of `0` to `1000`. Claude does poorly with that request, so any normalization happens in application code.

**Response format**

- [ ] If a program consumes the boxes, a structured outputs schema is defined so that they arrive as JSON and not as prose. One workable shape is an object with an `[x1, y1, x2, y2]` array per element found.

**Small targets**

- [ ] Fine details such as axis tick labels or toolbar icons have a plan, because downscaling costs them precision. The plan is either a high-resolution-tier model or sending a crop of the relevant region.
- [ ] Where crops are sent, the code shifts each returned coordinate by the crop's origin to recover its place in the full image.

**PDF input**

- [ ] No position logic depends on documents sent through PDF support. Those pages are converted to images on the server at sizes outside your control, which makes mapping coordinates back to the page unreliable.
- [ ] PDF pages that need coordinates are rasterized by your own code and pre-resized before upload, so that Claude processes the same image you keep.